Before writing any code, Oleg lists a design question for his web-testing tool server: if each connected assistant gets its own browser automatically, how long should that browser be expected to live? He cannot settle on an answer.

SEP-2567, the Final Model Context Protocol (MCP) proposal created 2026-03-11, explains why. Server authors decide what to scope to a session, yet they do not control what a session means. A Playwright server that ties a browser instance to the session needs to know whether that is one user turn, one agent process or one long-lived chat. The spec did not say, and hosts answered differently.

With sessions removed by the proposal, Oleg can use an explicit state handle. He exposes `create_browser()`, returns a `browser_id` and takes that ID in later tools. The model then decides which calls share a browser and which get separate ones.